An engineering manager at a travel startup is planning next quarter. His team's itinerary server remembers each traveler's draft per connection, and he has penciled in a grace period during which old and new behavior would both work after an upgrade.

For Model Context Protocol (MCP) sessions, that grace period was not planned. SEP-2567 (created 2026-03-11, Final status) specified a clean break: sessions would be removed in the next spec version, with no deprecation window. Servers that rely on session-scoped state stay on the older protocol version until they have migrated to explicit state handles, which are server-minted identifiers returned by a `create_*` tool and passed to later calls.

So he reorders the plan: keep the server on its present protocol version, finish the move to handles, then adopt the newer version. Because the SEP is a historical record, he confirms details in the current MCP specification and its changelog.